**Revocation on an MCP tunnel and its narrow use after a bad upload**

Revocation carries a risk on a Claude Enterprise MCP tunnel: if the certificate authority (CA) being revoked is in use, requests fail. That shapes how a bad upload is undone. After adding a CA, the Owner copies the full fingerprint from the row just added, and you compare it with the fingerprint of your local `ca.crt`. On a mismatch, the Owner revokes that one row, leaves the others alone, and adds the file again.